Local file previews in the Code part of Claude Desktop changed in v6.28899.2 (2026-11-19). Claude no longer runs code in a PDF, picture or video, and it only looks at PDFs. Sites that an HTML or SVG file embeds or calls show as signed out. If Claude opened the file, the preview loads web content and follows links only after the user chooses Load web content or opens the file themselves.